The Zoom Meeting SDK for Linux differs from the Zoom Video SDK in authentication, raw data access and platform, according to the `meeting-sdk/linux` skill in the partner-built Zoom plugin (anthropics/knowledge-work-plugins). The Meeting SDK authenticates with a JWT, and for external meetings it adds an OBF or ZAK token. It also requires a call to `StartRawRecording()` before raw data can be reached. By contrast, the Video SDK uses a JWT only and gives direct raw data access. The skill lists the Meeting SDK (Linux) as Linux only, and the Video SDK as running on Windows, macOS, iOS and Android.